The Zoom Meeting SDK is for human use cases only, according to a warning in the AI Companion reference of the partner-built Zoom plugin for Claude (in Anthropic's knowledge-work-plugins repository). The reference states that the SDK "does NOT support bots or AI notetakers." A developer whose project involves bot or automated AI processing is told to use rtms instead, which the same reference lists for real-time transcript access.